# Questions a platform team asks before adopting the MCP connector

The Model Context Protocol (MCP) connector, currently in beta on Claude Platform, lets a Messages API request reach remote MCP servers through the `mcp_servers` parameter with no separate MCP client.

**Does it work for batch jobs, and do they cost differently?**
Yes, it works. Requests sent through the Message Batches API can carry `mcp_servers`. An MCP tool call made inside a batch is priced the same as one made in a regular Messages API request.

**What happens to the data that passes to and from the servers?**
Anthropic retains it under its standard data retention policy. That includes tool definitions and execution results. Zero data retention (ZDR) arrangements do not extend to the MCP connector.

**Can we switch the feature off for the whole organization?**
An organization admin can. The control is **Allow access to the MCP connector**, found on the **Capabilities** page of the Claude Console. It is enabled by default, and flipping it may need up to an hour to take effect.

**Is that switch offered everywhere the connector runs?**
No. The connector is in beta on the Claude API, Claude Platform on AWS, Claude Models on Google Cloud (Anthropic managed), and Microsoft Foundry. The switch exists only on the first three.

**What do developers see once it is off?**
The outcome depends on the product:

| Product | Result with the setting off |
| --- | --- |
| Messages API | A request containing `mcp_servers` fails with error code `organization_mcp_servers_disabled` |
| Message Batches API | Every request in the batch that contains `mcp_servers` comes back with an `errored` result |
| Claude Managed Agents | Sessions cannot use MCP servers |